# Design note: size and time limits to plan around in Claude Code

Several Claude Code errors come from something being too large, too long or too slow. Knowing them in advance helps when you shape a task.

| What is limited | Message | Response |
| :- | :- | :- |
| Image file size | `File is too large to read as an image (the limit is 128MB)` | Use a file within 128MB. |
| Command length on Windows | `it is too long to hand to PowerShell on Windows` or `on Windows, one this long runs only if it can be checked whole` | Have Claude move the long text into a file and issue a short command. |
| Sandbox rules on macOS | `too long for macOS, which limits their total size` or `one path in the sandbox's rules is longer than macOS accepts` | Apply the fix stated in the message. |
| Workflow script time | `Script execution timed out after 30000ms without yielding` | Have Claude repair the section that doesn't await. |

Image reading has a second restriction that is unrelated to size. A pipe or a device can't be read as an image, and attempting it produces `Cannot read this as an image: <path> is a pipe or a device`.

The macOS messages describe two separate limits on the rules of the sandbox in which commands run: one on total size and one on the length of a single path. Fixes include shortening a path list or removing git worktrees that you no longer use.

The workflow limit concerns uninterrupted running. The failure occurs when one part of the script goes 30 seconds without awaiting anything.